**Claude Tag reads the full thread**

Claude Tag reads the entire thread in which it is asked something, including the messages that came before the request. As a result, a request can point back to an earlier remark in that thread without restating it. If a teammate raised a question about signups several replies ago, a request for a data warehouse chart can simply refer to that question instead of describing it a second time.